Aiyana coordinates volunteers for a community food bank. The AI she uses answers exactly what she types and nothing more, and she re-explains the team's situation whenever a request depends on what her colleagues arranged. She wishes it could take more initiative and fit its help to the people involved.

According to Claude Academy's course "Building effective human-agent teams," where the agent works matters here. When agents and humans work together in a shared space, an approach called multiplayer AI, agents are able to be more proactive and more personalized. In that space, things like meeting summaries and calendar updates are visible to every human and agent, so the context is shared.

Aiyana's solo use is single-player AI, which can leave information siloed. A reflection question from the course gives her a starting point: if an agent could see the team's shared space today, what should it notice first?